Accuracy matters more than price for a mining consultancy whose tool reads ore-grade charts, and its developer wants a reference figure for Claude Fable 5.1 working without a second model. Anthropic measured that on Chartography, a chart-reading benchmark, on Claude Managed Agents. At `high`, its default effort, Claude Fable 5.1 alone scored 82, 79 and 79 on October 7, 2026, a mean of 80.0. Those runs used the same implementation and platform settings as the Claude Opus 5.5 runs, so they are the ones to set beside Opus 5.5.

The earlier Claude Fable 5.1 runs of August 24, 2026, under the platform's launch serving settings, carry two caveats. Six attempts hit the 15-minute session cap and scored 0, and two charts per run were answered by Claude Opus 5 after a safety refusal.